**Letting a widget label incomplete data**

So that an in-chat widget can flag that it is displaying a shortened dataset, an MCP server that drops rows to fit its payload budget should report the fact inside the payload itself. Dropping rows is meant only for cases where full rows and pruned columns both still exceed the roughly 130KB limit. The `build-mcp-app` skill, part of the mcp-server-dev plugin in anthropics/claude-plugins-official, specifies the form of that report in its payload-budgeting reference: include `{ truncated: N }`.